# Archive or delete? Retiring an environment in Claude Managed Agents (Java SDK)

Claude Managed Agents, a beta feature reached in the Anthropic Java SDK through `client.beta()`, runs each session with an agent and an environment. An environment is created separately, and a session points to it by ID. When an environment is no longer wanted, there are two ways to retire it, and the sessions that use it decide which one applies.

**Start by looking at what exists.** `list()` returns the environments, and `retrieve(...)` fetches one by its ID.

```java
var client = AnthropicOkHttpClient.fromEnv();
var environments = client.beta().environments().list();
var env = client.beta().environments().retrieve(environment.id());
```

Here `environment` is an object returned earlier by `client.beta().environments().create(...)`.

**Choose archive when sessions still use the environment.** Archiving turns the environment read-only, and sessions that already exist on it carry on.

```java
client.beta().environments().archive(environment.id());
```

**Choose delete when nothing points to the environment.** Deletion carries a condition: it is possible only if no sessions reference the environment.

```java
client.beta().environments().delete(environment.id());
```

**Use the session call when the session is what should go.** Sessions have their own delete method, which takes a session ID rather than an environment ID.

```java
client.beta().sessions().delete(session.id());
```

| Situation | Call |
|---|---|
| Existing sessions must continue, and the environment should become read-only | `environments().archive(...)` |
| No session references the environment, and it should be removed | `environments().delete(...)` |
| One session should be removed | `sessions().delete(...)` |